A webmaster for a garden supply shop adds Zoom's campaign script to the storefront and tries to display it immediately. Sometimes his code runs before the object it needs exists, and the call fails. He wants it shown only once it is ready.

The Zoom plugin, a partner-built Claude plugin in anthropics/knowledge-work-plugins, offers a pattern called "Campaign SDK Ready Gate" for the Zoom Contact Center web Campaign SDK:

```javascript
window.addEventListener("zoomCampaignSdk:ready", () => {
  if (!window.zoomCampaignSdk) return;
  window.zoomCampaignSdk.show();
});
```

Two safeguards work in sequence. The call to `show()` is placed inside a handler for the `zoomCampaignSdk:ready` event, registered on `window`, so nothing happens until that event fires. Inside the handler, a guard returns early if `window.zoomCampaignSdk` is missing. Only when the object is present does the code call `window.zoomCampaignSdk.show()`. For the webmaster, the fix is moving his direct call into this handler.